**Q: ppt-template-creator: what rules must its generated skills follow?**

There are five PPT-specific rules in the ppt-template-creator skill, which lives in Anthropic's anthropics/financial-services repository and produces reusable skills from PowerPoint templates:

1. **Template in assets/**: the .pptx file is always bundled with the skill.
2. **Self-contained SKILL.md**: all instructions are embedded, with no external references.
3. **No manual bullets**: `paragraph.level` provides the hierarchy.
4. **Delete slides first**: existing slides are always cleared before new ones are added.
5. **Document placeholders by idx**: placeholder idx values are template-specific.

For general skill-building best practices, ppt-template-creator refers to the separate `skill-creator` skill.